The header `fast-mode-2026-02-01` has a narrow scope as a requirement. It is the one beta header listed as required for fast mode, the Claude setting that yields up to 2.5x higher output tokens per second, and it is listed for one pairing: the Messages API with Claude Opus 5. For Claude Fable 5.2, Claude Mythos 5.2, Claude Opus 5.6 and Claude Opus 5.5, no header requirement is listed. The same is true of fast mode in Managed Agents.